**Q: I assumed missing cross-origin isolation in a Zoom Meeting SDK Web app always shows up as an explicit error. Is that right?**

No, one of the listed symptoms carries no error text at all. The Meeting SDK Web reference in the partner-built Zoom plugin for Claude, "Web: SharedArrayBuffer and Gallery View", lists three symptoms. Two are messages: "SharedArrayBuffer is not defined" and "Your browser doesn't support gallery view". The third is performance degradation on certain machines or browsers. An app that simply runs worse for some users therefore fits the pattern too. For any of the three, the reference's check is whether the browser reports `crossOriginIsolated === true`, the value that shows the page is cross-origin isolated.